Idle sessions in a Claude Code self-hosted environment hold on to their runner by default. After a session's turn finishes, the session keeps its slot, and the runner stays locked to that session's owner. Any free slots on that runner are unavailable to other owners. On a fixed fleet (a static set of runner replicas), new sessions can then stay queued although every runner is online. A cloud scheduled task that starts a new session at each run can fill every slot this way. Self-hosted environments are a public beta on Team and Enterprise plans.